"Read and Write Apple Notes" is the name of Claude's Notes connector. It is a desktop extension, meaning that it runs in the Claude desktop app on a Mac. Through it, Claude reads and writes the Apple Notes app on that same computer, so content such as an exercise routine can be saved as a note. The extension is enabled under Desktop extensions once the desktop app is installed.